**Unified Claude: general availability date**

Unified Claude, which brings chat and Claude Cowork together, has been generally available since October 23, according to Anthropic's Claude changelog. The changelog gives that date in its entry titled "Unified Claude default-on for Enterprise." The same entry announces a further step: unified Claude is now on by default for eligible existing Claude Enterprise organizations whose admins had not turned it on or off.